A product counsel wrote three launch assessments and left them on her laptop. The weekly report mentions none of them, and she wants to know why. In the privacy-legal plugin of Anthropic's claude-for-legal repository, the `policy-monitor` skill does not enforce that outputs are saved. Its sweep scans only the configured outputs folder, so PIAs that the team never saves there will not be found. She can move the files into that folder, or she can use direct-query mode, which works without any saved outputs. That mode takes a description of a proposed practice and checks it against the current policy:

```
/privacy-legal:policy-monitor "We want to start using behavioral data to personalize onboarding emails"
```

The answer lists what is covered, missing, or conflicting, with suggested language for each gap and a timing recommendation.